**Reviewing a thousand source files with Claude**

An engineer needs Claude to carry out an identical review on each of a thousand source files. Code written against the Messages API can do this, but Claude Platform has another surface for large, repeated work: Claude Managed Agents. Before switching, the engineer should accept that the source files must either be uploaded or come in through a mounted GitHub repository, and that Managed Agents carries beta status. The engineer's platform also has to support it.